**Q: We run Claude Opus 5.5 at `high` effort for code fixes. Would one more notch up be a good deal?**

It is the most expensive step for the smallest gain in Anthropic's SWE-bench Pro subset results. Going from `high` to `xhigh` moved the share of tasks solved from 95.3% to 96.7% (the latter from a single run), while cost per task went from $0.29 USD to $0.74 USD. The lower steps paid off better: `low` solved 87.4% at $0.11 USD, and `medium`, the default, solved 92.8% at $0.21 USD. All four amounts are per task, not per solved task, so don't mix them with figures that divide by successes only.